Halfway through the quarter, a program manager named Dana realizes nobody has looked at the team's goals since kickoff, and nobody has agreed how to score them when the quarter closes. The metrics-review skill in Anthropic's product-management plugin addresses both moments for OKRs (Objectives and Key Results, where Key Results are the quantitative measures of an Objective).

At mid-period, the skill recommends reviewing the OKRs and adjusting effort allocation if some Key Results are clearly off track. At the end of the period, it says to grade them honestly on this scale:

- 0.0-0.3 means missed.
- 0.4-0.6 means progress.
- 0.7-1.0 means achieved.

Dana schedules the review now, so people can still be shifted toward lagging Key Results, and shares the scale for use at the close. A grade of 0.5 will count as progress, and 0.7 as achieved.